**Claude Fable 5.2: request shapes rejected before the preserved-thinking check**

Claude Fable 5.2 rejects several request shapes before it runs the preserved-thinking check, which matches replayed `thinking` blocks to their conversation. The rejected shapes are:

- `thinking.type` set to `enabled` or `disabled`
- a forced `tool_choice` (`any` or `tool`)
- an assistant prefill as the last message
- non-default `temperature`, `top_p` or `top_k`

Requests captured on an older model may contain these, so list and convert them before replaying the capture for measurement.